# Worked example: a mirror-backed `checkout` hook for a Claude Code self-hosted runner

A platform team wants Claude Code sessions in its self-hosted environment (public beta, Team and Enterprise plans) to fetch from a read-through mirror over HTTPS. The `checkout` lifecycle hook fits, because the runner executes it instead of its built-in clone and fetch. It runs per repository at every session start, including resumes and requeues.

```bash
#!/bin/bash
set -eu
echo "checkout requested from ${CLAUDE_RUNNER_CLIENT_PLATFORM:-}"
mirror=$(your-mirror-lookup "$CLAUDE_RUNNER_REPO_URL")
git init "$CLAUDE_RUNNER_CHECKOUT_PATH"
cd "$CLAUDE_RUNNER_CHECKOUT_PATH"
git fetch "$mirror" "${CLAUDE_RUNNER_REPO_REF:-HEAD}"
git checkout --detach FETCH_HEAD
```

`your-mirror-lookup` is the team's own helper. Its input, `CLAUDE_RUNNER_REPO_URL`, already reflects any `--git-host-rewrite` and `--git-ssh-rewrite` settings.

`CLAUDE_RUNNER_REPO_REF` may hold a branch, tag, commit SHA, or a full reference name such as `refs/heads/<branch>` or `refs/pull/<number>/head`. An empty value means the repository's default branch, which is why the script substitutes `HEAD`.

The hook's obligation is to leave a working tree at the absolute path in `CLAUDE_RUNNER_CHECKOUT_PATH`, checked out at the requested revision. Ending on a detached HEAD is acceptable, since the runner creates the session's working branch on top of it.

The log line reads `CLAUDE_RUNNER_CLIENT_PLATFORM`, available on Claude Code v2.1.229 or later, which names the surface that created the session, such as `web_claude_ai`, `desktop_app`, or `ios`. It is unset when no surface was recorded or recognized, so under `set -u` it needs the `:-` default.

On v2.1.280 or later, the git commands here also receive settings that the runner fixes through `GIT_CONFIG_COUNT`, `GIT_CONFIG_KEY_n`, and `GIT_CONFIG_VALUE_n`.